**A Claude Tag rotation event with no Bundle ID**

Grouping Claude Tag Activity Feed events by Bundle leaves out any `ccr_agent_proxy_credential_rotated` event that carries no Bundle ID. Such an event, in which the credential keeps its `id`, comes from a sign-in or automatic renewal for a credential of type `oauth2_authorization_code`. A different pattern, one credential created and another deleted, is what the feed shows when a sign-in replaces the secret of an `mcp_oauth` credential. Only Claude Enterprise organizations have the Claude Tag API, which is in beta.